**Could someone share wording that stops a Claude coding assistant from guessing what a file contains?**

Anthropic has a sample prompt for minimizing hallucinations in agentic coding. It sits inside `<investigate_before_answering>` XML tags, and its first three sentences are:

```text
<investigate_before_answering>
Never speculate about code you have not opened. If the user references a specific file,
you MUST read the file before answering. Make sure to investigate and read relevant
files BEFORE answering questions about the codebase.
</investigate_before_answering>
```

Those lines set three rules. Unopened code is off limits for speculation. A file that the user names has to be read before Claude replies. Broader questions about the codebase require investigating and reading the relevant files first. The full sample adds one more sentence, which bars claims about uninvestigated code unless Claude is certain of the correct answer.